A message written before enablement, and still within the retention window, might or might not produce an event when an Anthropic employee views it, because Anthropic does not guarantee coverage for earlier content. Newer content can also face a gap, since coverage may lag enablement by up to 2 hours. For these reasons, the date on which the feature was enabled for an organization or workspace marks the start of reliable coverage for Access Transparency, Claude Platform's Compliance API record of human access.